**Go per-session entrypoint: `HandleItem`**

`HandleItem`, called on the worker returned by `environments.NewEnvironmentWorker` in the Go SDK, services one already-claimed work item without polling. In a Claude Managed Agents (beta) self-hosted sandbox that hosts one session per container, the entrypoint first derives a context from `signal.NotifyContext` and then hands that context to `HandleItem` with empty options. `client` below is the Go SDK client.

```go
ctx, stop := signal.NotifyContext(ctx, os.Interrupt, syscall.SIGTERM)
defer stop()

environments.NewEnvironmentWorker(client, environments.EnvironmentWorkerOptions{Workdir: "/workspace"}).HandleItem(ctx, environments.HandleItemOptions{})
```